Once a graphic has been posted, fixing it is difficult, so a marketing design made with Claude needs review ahead of export or sharing. Begin with the borrowed material: every line, number and quote should match its original file exactly. Next come the words Claude wrote itself, which need approval or a replacement. A headline that turns out not to be an approved line, for example, is fixed by asking for the change in the chat that produced the design. Anthropic's AI Fluency course calls this kind of evaluation discernment.